A result from a long MCP (Model Context Protocol) server job can show up in a Claude Code conversation other than the one that launched it. That happens when, with an MCP task still running, you ran `/clear` or `/branch`, or used `/resume` on a different session that wasn't running in the background: Claude Code delivers the result to the conversation you are now in, provided it has stayed open. Once you have exited, the session to pick with `claude --resume` is the original one where the task began.